**Q: Just confirming: the candidates Claude finds for a buying committee aren't saved until I sign off on the names?**

Correct. Under the Common Room plugin's account-research skill, Claude saves buying-committee candidates only after you approve the names. The candidates are Prospector contacts found at the account's domain, and the save is done with commonroom_create_object using `prospectorContactId`.

Adding the contacts to a segment is optional. Claude does it if you ask, and it is subject to the same approval. Once the chosen people are saved, the skill has Claude offer outreach through compose-outreach.